**Who approves browser actions when telemetry is off in Claude Code**

In sessions with telemetry disabled, browser actions used to be handled by the prompts of the Chrome extension itself. That difference ended on August 28, 2026, with Claude Code 2.1.251. Whether telemetry was on or off, Claude Code's permission checks then applied to browser actions in every case. The feature affected by this change was Claude in Chrome.